Bucket registration in Enterprise Frontier Safeguards (EFS) has to be repeated if the bucket's activation is refused after the platform deleted the customer's user profile. On Claude Platform, the platform deletes the existing registration first. It then registers the customer's bucket again, using the customer's current user profile and a new bucket name. Finally, it gives the customer the new file and commands from **Finish setup**.